# The Zoom Video SDK for Linux: What It Covers

Anthropic's knowledge-work-plugins repository on GitHub has a partner-built folder, and inside it is the Zoom plugin, a Claude plugin for planning, building and debugging Zoom integrations. One of the plugin's skills is named `video-sdk/linux`. It gives guidance for developing with the Zoom Video SDK on Linux, covering C++ integration for video sessions, raw audio/video capture, screen sharing, recording and real-time communication.

The skill describes the SDK as a C++ library. In its account, the library enables headless video conferencing bots, the capture and injection of raw media, cloud recording, live streaming and real-time transcription.

Raw media moves in two directions. Raw data access captures audio and video frames from a session, with video in YUV420 and audio in PCM. Raw data injection goes the other way and sends custom audio or video into a session. Screen sharing has a similar pair of options: an application can share screens, or it can inject a custom share source.

Session management, meaning joining and leaving Video SDK sessions, sits alongside a longer list of features. Cloud recording stores sessions in Zoom cloud, and live streaming sends them to RTMP endpoints such as YouTube. Chat and commands provide in-session messaging and command channels, while live transcription turns speech into text in real time. Subsessions supply breakout room support. The library also has collaborative whiteboard features and annotations on screen shares.